The `cma-sandboxes` chart runs the dispatcher and the sandbox pods of self-hosted Claude Managed Agents in the Kubernetes namespace `cma`. On Google Kubernetes Engine (GKE), its values file `cma-values.yaml` sets `platform: gke`, `image.registry`, `release`, and an `egress` block. Copy the `release` line from `cma-server-values.yaml`, because this chart refuses `helm upgrade` without it, just as the server chart does. Install from the top directory of the extracted release archive:

```bash
helm install cma kubernetes/chart --namespace cma -f cma-values.yaml --wait
```